**Recording that a user's account is suspended**

A platform that has suspended one of its users can record this on the user's Claude API profile with a single request. The call goes to `api.anthropic.com`, passes the API key as a bearer token and sets `anthropic-version: 2026-10-21`:

```bash
curl https://api.anthropic.com/v1/user_profiles/$USER_PROFILE_ID -H 'Content-Type: application/json' -H 'anthropic-version: 2026-10-21' -H "Authorization: Bearer $ANTHROPIC_API_KEY" -d '{"external_user_details": {"account_status": "suspended"}}'
```

`$USER_PROFILE_ID` holds the profile's `uprof_...` ID. The request is a POST to Update User Profile, and the field it changes is `account_status` within `external_user_details`, a parameter that the legacy beta headers `user-profiles-2026-03-24` and `user-profiles-2026-08-18` do not accept.